**Q: Python, minimal code: fast `claude-opus-5-5` request, refusal goes to Claude Opus 4.8 at normal speed, and I log who answered. How?**

A: Use client-side fallback with the Anthropic Python SDK. Add `BetaRefusalFallbackMiddleware` to the client and give the entry `"speed": None`.

```python
from anthropic import Anthropic, BetaRefusalFallbackMiddleware

client = Anthropic(
    middleware=[
        BetaRefusalFallbackMiddleware([{"model": "claude-opus-4-8", "speed": None}]),
    ],
)

response = client.beta.messages.create(
    model="claude-opus-5-5",
    max_tokens=1024,
    speed="fast",
    messages=[{"role": "user", "content": "Explain how SQL injection is prevented."}],
)
print("Served by", response.model)
```

The first call asks Claude Opus 5.5 for fast mode. `None` removes `speed` from the retry, so a refused request goes to Claude Opus 4.8 at standard speed. For your log, read `response.model`, which names the model that served the response.